**Why did Claude Sonnet 5 answer "which port does this config use?" in a line, then write pages when I asked about architecture trade-offs? Our Slack bot needs compact replies.**

Claude Sonnet 5 calibrates response length to how complex the task is, with no fixed verbosity as a default. Simple lookups usually get shorter answers, and open-ended analysis usually gets longer ones, which matches what you saw.

When a product depends on a particular style or length, as your bot does, the prompt might need tuning. An instruction like this one reduces verbosity:

```text
Provide concise, focused responses. Skip non-essential context, and keep examples minimal.
```

If a specific habit such as over-explaining remains, add further instructions aimed at it.